**Being slower is not enough to be eliminated**

After Claude model, effort and thinking combinations are screened on part of an eval, a slower candidate is eliminated for speed only if it trails another by more than run-to-run noise while offering neither higher quality nor a lower cost. Missing the quality bar by more than a preset margin also removes it. Separately, a candidate whose measured cost exceeds the per-task limit beyond the noise receives no full eval pass. A measured latency search on the Claude API names this step dropping only clear losers.